**What do skills have to do with tools? Someone told me that stripping tools from a Claude Managed Agents session can fail because of them.**

They were right. Skills in Claude Managed Agents (beta) depend on the `read` tool. When you create a session with an `agent_with_overrides` object that sets `tools` to `null` or `[]`, the outcome turns on the session's effective `skills`, meaning the value after overrides are applied. A non-empty value gets the request rejected with a 400 error, and an empty one lets `tools` be cleared. Because `skills` can itself be cleared, an agent that has skills can run one session without tools if you empty both, as in this Python value for `agent`:

```python
agent_arg = {
    "type": "agent_with_overrides",
    "id": agent.id,
    "skills": [],
    "tools": [],
}
```